**Chats, all data, projects, artifacts: which retention settings count**

Custom retention periods in claude.ai can be set for chats, for all data, for projects, or for artifacts. Only the first two kinds govern local sessions, the Claude Enterprise sessions on users' machines that the Compliance API returns. A period for projects or for artifacts leaves local session storage untouched. An organization manages these periods on the **Data and privacy** page, found under **Organization settings** in claude.ai.